**Q: Our finance team bills everything to client-matter numbers. Am I right that Claude Enterprise can report spend against those, so we wouldn't have to adopt a separate coding scheme?**

Yes. Project tags, which Anthropic announced in beta for Claude Enterprise on November 6, 2026, let spend be reported against the codes a finance team is already using. Anthropic gives a charge code and a client-matter number as its examples. A project tag is a label whose value is set on a project, so a project can carry the matter number your team bills to, and its spend then groups under that value. Keep in mind that the report covers most project spend, and that work done outside a project isn't tagged.